A finance analyst at a media company has heard that some agents were set to produce output more quickly at a higher price. She asks an engineer for a list of them.

The engineer reads `items.model.speed` from the `anthropic_beta_agents` data source in the Anthropic Terraform provider. This read-only String is the inference speed mode, and its available values are `"standard"` and `"fast"`. The default is `standard`. According to Anthropic's description, `fast` provides significantly faster output token generation at premium pricing.

```hcl
data "anthropic_beta_agents" "all" {}

output "fast_agents" {
  value = [
    for a in data.anthropic_beta_agents.all.items :
    a.name if a.model.speed == "fast"
  ]
}
```

Not all models support `fast`, and invalid combinations of model and speed are rejected at create time.